Priya builds the web tool that an insurance agency's staff use to track customers, and she wants a Zoom dialer to appear inside it. She can't tell how a click in the dialer would reach her own code.

The phone skill of the partner-built Zoom plugin for Claude, kept in Anthropic's knowledge-work-plugins GitHub repository, describes the front end of a Zoom Phone integration as a chain. The user or agent UI communicates with the Smart Embed iframe, served from applications.zoom.us, through postMessage events. The iframe then passes an event stream and call controls to a CRM web app. That CRM web app has two jobs: it acts as the event bridge, and it holds the UI state. In Priya's case her own tool is the CRM web app, so it sits below the iframe and handles what the iframe sends.